# Reading Claude Code plugin messages, and one missing dialog

Three messages and one silent symptom that appear during Claude Code plugin development each have a specific meaning. This reference pairs them with their remedies.

### `path is a file; skills entries must be directories containing SKILL.md`

In a plugin, the unit of a skill is the directory, and `SKILL.md` is the file inside it. The message means that a `skills` entry in the manifest names the `SKILL.md` file itself. Point the entry at the directory that contains the file.

### `<directory> is not a plugin or skill folder`

This one comes from `claude plugin eval init`, which scaffolds an eval suite under the current working directory. Run from a home directory, or from the root of a repository whose plugin is in a subdirectory, it stops so that no `evals/` directory is created where the plugin would never see it. Rerun it where `.claude-plugin/plugin.json` or the skill's `SKILL.md` is found, or add `--eval-dir` to choose another location deliberately.

### `N userConfig options not yet set`

A plugin's `userConfig` options are the values it asks its users to set. When some remain unset after `claude plugin install` in the shell, the command can print:

```text
N userConfig options not yet set — run /plugin configure <plugin>@<marketplace> in Claude Code, or pass --config KEY=VALUE.
```

An added `(M required)` after `not yet set` signals that at least one counted option is required.

### No configuration dialog during an in-session install

Installing with `/plugin install <plugin>` in a session, or from the Discover tab in `/plugin`, opens the dialog when an option meets three conditions: it's marked `required`, it has no `default` value, and it isn't set yet. If no dialog appeared, compare the plugin's options against those conditions. To open the dialog later, run `/plugin configure <plugin>@<marketplace>` in a session.